# How to turn a GitHub branch page into a validate_repository request

You have `https://github.com/example-org/claude-plugins/tree/staging` open in a browser and want to know what a synchronization of that marketplace would do. The Plugins API for Claude Enterprise organizations answers through `validate_repository`, which reads a public GitHub repository and needs the `read:plugins` or `write:plugins` scope.

**1. Cut the URL back to owner and repository.** `repository_url` must look like `https://github.com/{owner}/{repo}`, with an optional `.git` suffix. Leaving `/tree/staging` on it returns `400`. So do embedded credentials, another host, a port other than 443 or 80, or more than 2,048 characters.

**2. Move the branch into `ref`.** Allowed characters are ASCII letters, digits, `.`, `_`, `-`, `+` and `/`. An empty value, a `..` sequence or a length above 255 characters gives `400`.

**3. Send only those two fields.** An extra field, a missing `repository_url` or a body that is not a JSON object is also a `400`. With the Anthropic Python SDK:

```python
import anthropic

client = anthropic.Anthropic()

report = client.organization.plugin_marketplaces.validate_repository(
    repository_url="https://github.com/example-org/claude-plugins",
    ref="staging",
)

print(f"valid: {str(report.valid).lower()}")
```

**4. Read the report even when the call succeeds.** A typo such as `stagign` is a well-formed `ref`, so the request goes through with `valid: false`, and `manifest_error` says the branch was not found.

**5. Interpret each code by its position.** Codes are stable, but new ones might appear. One in `manifest_error_code` means the content could not be validated. One on a `plugin_errors` entry means that plugin would be skipped. One on a warning means validation found no reason to skip the plugin. When a plugin has multiple problems, `error` joins their messages and `error_code` belongs to the first.